Every question typed into a museum's exhibit kiosk travels with the same long set of curator notes as instructions. The Rust developer would like Claude to reuse those notes across visitors.

Prompt caching on the Claude API fits, using an explicit breakpoint: a marker placed on the block to be cached. In the Rust SDK (the `anthropic` crate, in beta), the notes become a `TextBlockParam` instead of a plain string, the block receives `cache_control`, and the `system` setter gets it inside an array.

```rust
use anthropic::types::messages::{CacheControl, TextBlockParam};

let system = TextBlockParam::new(curator_notes).cache_control(CacheControl::ephemeral());
let message = client.messages().create(params.system([system])).await?;
```

In this code, `params` is a `MessageCreateParams` holding the model, such as `claude-opus-5-6`, the visitor's question and `max_tokens`. The square brackets in `params.system([system])` make the one-block array. Both imported types come from `anthropic::types::messages`.